# Lab exercise: send two files, then inspect the plugin object

**Goal:** create a plugin from unpacked files with the Python SDK and check the response against predictions.

**You need:** an Enterprise Admin API key with `write:plugins` in a Claude Enterprise organization. The Plugins API does not serve Claude Console organizations or those with HIPAA readiness enabled.

**Step 1. Upload.** This code calls `POST /v1/organizations/plugins`:

```python
client = anthropic.Anthropic()

with (
    open(".claude-plugin/plugin.json", "rb") as manifest,
    open("skills/account-research/SKILL.md", "rb") as skill_md,
):
    plugin = client.organization.plugins.create(
        files=[
            (".claude-plugin/plugin.json", manifest),
            ("skills/account-research/SKILL.md", skill_md),
        ],
    )

print(f"served_version_id: {plugin.served_version_id}")
```

**Step 2. Explain the tuples.** Each `(filename, file)` pair becomes one `files[]` part of the `multipart/form-data` body, and the part's file name sets the path within the plugin. A bare file object would be sent under its base name, so the manifest would arrive as `plugin.json` and would not be found. The alternative is a single `.zip` or `.plugin` archive, passed as `files=[archive], release_notes="First release"`, which also suits clients that cannot set paths. Adding `marketplace_id` sends the upload to a named marketplace.

**Step 3. Predict these fields, then compare.** The expected values follow the API's example create response.

| Field | Expected |
| --- | --- |
| `type` | `plugin` |
| `served_version_id`, `latest_version_id` | One identical `pluginver_` ID |
| `served_version_pinned` | `false` |
| `owner` | `{"type": "organization"}` |
| `created_by` | Type `api_actor`, with an `api_key_id` |

Locate `components`, `reach`, `marketplace_id` and the two `organization_installation_preference` fields as well.

**Step 4. Look at the scan.** If content scanning is on, `content_scan` shows `status` as `processing`, with `assessment` and `reason` both `null`. The verdict is delivered asynchronously, so this response cannot tell you whether the plugin passed.